A game developer needs to start a long build from her terminal, step away from it, and check on its output later without keeping a window tied up.

Claude Code 2.1.154 added a way to do that. In `claude agents`, the view of Claude Code's agent sessions, she types an exclamation mark followed by the shell command:

```
! <command>
```

The command runs as a background session that she can attach to and detach from, so she can look in on the build, leave, and return.

The same feature is available straight from the command line, without opening the agents view first:

```
claude --bg --exec '<command>'
```

In both forms she replaces `<command>` with her build command.